At noon, the operator of a ski-resort snow-report generator cuts the spending limit from $20 to $10, yet the morning's job carries on past $10. The limit was changed on a Claude Managed Agents deployment (beta), and a deployment's new budget reaches only the sessions it starts afterward. A session already running keeps the cap copied onto it at the start.

Changing the morning job's cap takes an update to that session itself, shown here with the Python SDK (`"1500"` cents is $15):

```python
client.beta.sessions.update(
    session.id,
    budget={
        "type": "limit",
        "max_list_cost": {"amount": "1500", "currency": "USD"},
    },
)
```

The new value may be lower than the old cap, but it must be strictly greater than the list cost that session has consumed, or the update returns a 400 error.